**My script catches `claude_code_key_creator_not_member` under a 403 branch when it fetches Message Batch results from the Claude API. A teammate says that branch will never fire. Who's right?**

Your teammate. On the Retrieve Message Batch results endpoint (`GET /v1/messages/batches/{message_batch_id}/results`), the error code `claude_code_key_creator_not_member` comes with HTTP status 400, not 403. The code itself is in the response body, as the value of `error.details.error_code`.

Move the check into your 400 handling and match on that field. The match matters because the endpoint's other listed codes, `cmek_key_disabled` and `organization_on_hold`, are also returned with status 400, so a bare status check would lump all three together.